Halfway through a customer's long chat about a broken dishwasher, an appliance-repair assistant built on the Claude API swaps in a leaner instruction block and a shorter tool list. The developer wanted faster replies and pushed the slimmer version to every open session at once.

The timing is the mistake. Changes that shrink a prompt, whether by trimming it, deferring parts of it or making data access more efficient, edit the request's `system` or `tools` fields. They belong between conversations, because changing the tools or editing anything already sent can restart the prompt cache, which otherwise lets Claude skip reprocessing the unchanged start of the prompt. Open chats should finish on the configuration they began with, and only new ones should get the slim version. If a live chat needs a new instruction, append a mid-conversation system message and leave `system` as it is.